The plugin-settings skill, part of the plugin-dev plugin in anthropics/claude-plugins-official, says to sanitize user input when a Claude Code plugin writes it into a settings file. Its example escapes double quotes in `USER_INPUT` with `sed`, stores the result in `SAFE_VALUE`, and writes it as a quoted frontmatter value to the file at `STATE_FILE`.

```bash
# Escape quotes in user input
SAFE_VALUE=$(echo "$USER_INPUT" | sed 's/"/\\"/g')

# Write to file
cat > "$STATE_FILE" <<EOF
---
user_setting: "$SAFE_VALUE"
---
EOF
```